makebox-crm-operator is a component of MakeBox for GoHighLevel, the Claude marketplace plugin that connects the GoHighLevel CRM to Claude. It investigates or operates an authorized GoHighLevel location. To do so it uses MakeBox MCP, the plugin's route to GoHighLevel, and whichever of the plugin's bundled skills are relevant. Those bundled skills include makebox-ghl, makebox-ghl-api and makebox-ghl-calendar-sales.